# Timeline: one coding session from creation to deletion

The stages below follow a single session on self-hosted Claude Managed Agents, deployed with Docker Compose and a database. In this product you run the server, the database, and the sandboxes.

**The session starts.** The agent works on a clone of a private repository in the session's `/workspace` directory, whose files live in a volume on the Docker host. Every member of that host's `docker` group can read them, the clone included.

**The model replies.** Each reply produces a record that lets an administrator trace the reply to its session and to the people behind it. A record has no conversation content in it. It consists of IDs and, where single sign-on is in use, people's identifiers, which can be email addresses. The default lifetime is 45 days.

**Someone sends a delete too early.** The session is still running, and the server can refuse a delete in that state.

**The session is archived and left alone.** Nothing expires it. The server deletes no session for being old, whether or not it is archived.

**The stack is stopped overnight.** The `/workspace` volume is untouched, because a stopped stack removes no volumes. The files stay until the stack removes that volume.

**The session is deleted through the API.** The session and its history leave the database. Several things outlast the delete:

- the session's ID, which the server keeps
- model reply records that are still within their retention period
- copies in database backups
- logs and traces that were exported
- whatever the agent wrote to a memory store

On Kubernetes, the session's `/workspace` volume can likewise stay after the delete.